**Where the remaining customers' requests go**

Only some of the restaurant groups on a menu-planning platform have been approved for Anthropic's Enterprise Frontier Safeguards (EFS). The developer has one fallback branch labeled "everyone else" and wonders whether all the other groups can share it.

Claude Platform separates them into two cases. A group that gets zero data retention (ZDR) instead of EFS has its requests sent through the workspace for ZDR traffic. A group with neither EFS nor ZDR has its requests sent through the workspace without EFS. The fallback branch therefore becomes two branches, selected by whether the group gets ZDR.

Neither kind belongs in the workspace with EFS on. Until Anthropic approves a customer's user profile for EFS, Anthropic can refuse that customer's requests there. The customer's user profile ID is sent in the `anthropic-user-profile-id` header.